**How do I turn off the idle timeout on the Claude Managed Agents session tool runner in Go?**

Set `MaxIdle` in `anthropic.SessionToolRunnerOptions` to a pointer to a zero duration. The session tool runner is the Go SDK's beta helper that executes allowed custom tool calls, and a zero `MaxIdle` gives it no idle timeout:

```go
runner := client.Beta.Sessions.Events.NewToolRunner(runCtx, session.ID, anthropic.SessionToolRunnerOptions{
    Tools:   []anthropic.BetaTool{runTests},
    MaxIdle: anthropic.Ptr(time.Duration(0)),
})
defer runner.Close()
```

The `anthropic.Ptr` helper wraps `time.Duration(0)` for the field. Here `runTests` is your custom tool and `runCtx` is a cancellable context. In the standard pattern, your event loop cancels `runCtx` when it returns, which stops the runner even though it has no idle limit.